**Leftover files from a plugin's bundled server**

Short on disk space, Elias, a backend developer, removed a Claude Code plugin that shipped its MCP server as a bundle file. He still sees files under `~/.claude/plugins/mcpb/` and wonders whether to write a cleanup job.

That folder holds files extracted from plugins' MCP bundles, and Claude Code manages it. When an uninstall deletes a plugin's options and secrets, as normally happens on removing its only remaining installation, Claude Code also deletes the files that v2.1.326 or later extracted there from that plugin's bundles. It keeps them while another plugin uses an identical bundle.

```bash
claude plugin uninstall formatter@my-marketplace
```

Whatever extracted files Elias still finds are cleaned up automatically once no session has used them for the `cleanupPeriodDays` period, so he doesn't need a job of his own.